**`case _:` in the subagent's tool dispatch**

`case _:` is the fallback branch for tool names that the subagent loop does not recognize in Anthropic's Python orchestration mode example for the Claude API. Subagents are offered `bash` and `report_findings`, and any other name lands here. The branch raises nothing. It produces the text "unknown tool: <name>" with `is_error` set to true, and that pair becomes the `tool_result` for the call.

```python
match block.name:
    case "report_findings":
        report = json.dumps(block.input, indent=2)
        output, is_error = "Findings recorded.", False
    case "bash":
        output, is_error = handle_bash_block(block)
    case _:
        output, is_error = f"unknown tool: {block.name}", True
```